The manifest URL and an Entra ID claim are two channels that delay a corrected OpenTelemetry collector address in Claude for M365, the Claude add-ins for Excel, PowerPoint, Word, and Outlook. When `otlp_endpoint` is fixed in either place, users who are already connected get the new value only after they log out and sign in again. That step has a cost: logging out deletes their saved Outlook conversations and writing style.